**Q: Can Claude touch Apple Notes or Messages, or is it limited to the connectors I see on the web?**

It can, through extensions in the Claude desktop app on a Mac. These are separate from connectors. Connectors link Claude to tools like your email, docs, and CRM, and they're available wherever you use Claude. Extensions, such as Apple Notes or Messages on a Mac, are something the desktop app offers in addition. Add them from Extensions in the desktop app.

Once they're added, you can make requests like "Turn the action items from this thread into a new Apple note" or "Text Sam that I'm running ten minutes late."